`models.retrieve` and `models.list` are the Claude Models API methods in both the Anthropic TypeScript SDK and the Anthropic Python SDK. The first fetches metadata for one model by ID, such as `claude-opus-4-8`, and the second lists models. In TypeScript, as in Python, iterating over the result of `models.list` auto-paginates, so a loop moves through the pages on its own.